**Listing every Message Batch without page-handling code in Python**

Getting all the items from a Claude API list method means reading several pages, because those methods are paginated. In the Anthropic Python SDK, iterating over the list call is enough: use `for` with the synchronous client and `async for` with the async one. The SDK requests further pages when the loop needs them, a feature called auto-pagination.

```python
import asyncio
from anthropic import AsyncAnthropic

client = AsyncAnthropic()


async def main() -> None:
    async for batch in client.messages.batches.list(limit=20):
        print(batch.id)


asyncio.run(main())
```